The "View effective role" modal on Claude Enterprise plans lists a member's assigned custom roles and has three tabs. Capabilities shows each capability with a "Granted by [role name]" label identifying the role that turned it on. Permissions shows each admin permission area with its effective level (No access, Can view, or Can manage) and the granting role. Connectors shows each connector's effective permission level and which role grants it. The modal is read-only, so changing a member's access means editing the roles assigned to their groups.